The `research-start` skill, part of the legal-clinic plugin in Anthropic's claude-for-legal GitHub repository, builds research roadmaps for law school clinic students. Step 3 of its workflow tells Claude to mark doubt openly: "Uncertainty is stated, not hidden." If Claude cannot tell whether a legal source is relevant or current, it attaches an `[UNCERTAIN: ...]` flag. The skill gives this example:

```
[UNCERTAIN: whether [State] has a specific statute on this vs. common-law doctrine only — the search will tell you]
```